**My first webpage from Claude wasn't quite right. Did I write the prompt wrong?**

I figured a good enough prompt would nail it in one go.

**Answer:** Not necessarily, since reaching a final webpage design with Claude can take iteration. Treat the first output as something to assess. Open the page, work out what is missing, and prompt Claude for those improvements in the same conversation. You might ask it to adjust the colors, change the order of your projects, modify some text, or move away from default typography. If you can't pin down the problem yourself, ask Claude to grade its own output against high quality standards and refine it.